A hiking-route recommender lets a fast model consult stronger ones, and different regions use different helper models. The transcript viewer treats all consultations alike, so some rows show advice while others are blank.

With the Claude API advisor tool (beta, enabled by `betas=["advisor-tool-2026-03-01"]`), the response block is always `advisor_tool_result`, whichever advisor model answered and whether or not it succeeded. The difference lies in the block's `content`, a discriminated union: its type is `advisor_result` (plaintext), `advisor_redacted_result` (encrypted) or `advisor_tool_result_error` (failed). Branch on that inner type, not on the block type. In Python:

```python
for block in response.content:
    if block.type != "advisor_tool_result":
        continue
    result = block.content
    if result.type == "advisor_result":
        print(result.text)
    elif result.type == "advisor_redacted_result":
        print("encrypted advice")
    elif result.type == "advisor_tool_result_error":
        print(result.error_code)
```